**I'd like a startup check that confirms what Claude Sonnet 5 supports before my worker accepts jobs. Is there something to call?**

Yes, the Models API. It lets code query the limits and capabilities of a model programmatically, so your worker can ask about Claude Sonnet 5, whose Claude API model ID is `claude-sonnet-5`, when it boots, instead of depending on constants that someone typed in by hand.

For reference while you build the check, the published limits for Claude Sonnet 5 are a context window of 1M tokens and a maximum output of 128K tokens on the synchronous Messages API. Its published capabilities include text and image input, text output, and adaptive thinking, in which the model decides how much to think.